Anthropic's Microsoft 365 connector applies sensitivity label blocking (beta, Claude Enterprise plans) at the level of the connected Microsoft Entra tenant. Microsoft Purview labels that an Owner or Primary Owner blocks are blocked for everyone who uses the connector with a work or school account from that tenant, including people who aren't in the Claude organization. When a second Claude organization connects to the same tenant, the connector blocks any label that either organization chose.